To make a generated Excel formula point at the intended line item in a complex model, Python code can look up row numbers by name in a dictionary:

```python
row_refs = {
    'revenue': 5,
    'cogs': 6,
    'gross_profit': 7,
    'ebitda': 12
}

margin_formula = f"=B{row_refs['ebitda']}/B{row_refs['revenue']}"
```

The basic version saves each row number as data is written, for example `revenue_row = row` and `ebitda_row = row`, and builds a formula such as `f"={get_column_letter(col)}{ebitda_row}/{get_column_letter(col)}{revenue_row}"`. Both forms are recommended by datapack-builder, the skill for building financial data packs in the investment-banking plugin of anthropics/financial-services.